File paths, directory structures and schema fields are meant to stay out of the conversation while a user builds a plugin in Claude Cowork, with one exception: when the user requests them. The discussion is supposed to use everyday wording and center on the plugin's behavior once it is built. That instruction to Claude is the "Nontechnical output" note in create-cowork-plugin, a skill hosted in the anthropics/knowledge-work-plugins repository.